Guessing what kind of object came back by checking which fields are non-empty has made a Go screenplay-feedback tool fragile. Its author is handling a Claude API response value that can take several shapes, known as a union.

The Anthropic Go SDK represents a response union as one flattened struct that holds every possible field from each object variant. To work with one shape, convert the struct: call the variant's `.AsFooVariant()` method (`Foo` is a placeholder), or call `.AsAny()` where the union has it and use a type switch or type assertion. The content blocks of a `message` returned by `client.Messages.New()` can be handled like this:

```go
for _, block := range message.Content {
	switch variant := block.AsAny().(type) {
	case anthropic.TextBlock:
		fmt.Println(variant.Text)
	default:
		// another variant
	}
}
```